**What fields should I expect on each channel that Claude Tag's channel list returns?**

In the example response for the beta endpoint `GET /v1/organizations/claude_tag/slack_channels` of the Claude API, a channel object has `id`, `type` (the value `"slack_channel"`), `created_at`, `updated_at`, `slack`, `settings` and `sources`. The `slack` object holds Slack's identifiers, `channel_id` and `workspace_id`. Both `settings` and `sources` have six members: `enabled`, `environment_id`, `guest_policy`, `instructions`, `model` and `reply_mode`. The example's `settings` is:

```json
"settings": {
  "enabled": true,
  "environment_id": "environment_id",
  "guest_policy": { "type": "allow" },
  "instructions": "instructions",
  "model": "model",
  "reply_mode": { "type": "automatic" }
}
```

In `sources`, the example shows `instructions` as an array and the other five members as single objects.